`version` and `id` are attributes to read from an `anthropic_beta_agent` resource in the Anthropic Terraform provider (beta). Every change to the resource publishes a new server-side version of the agent, and `version` is exported so that you can pin to one. A Claude Managed Agents session needs the agent's `id` together with the `id` of an `anthropic_beta_environment`. For resources labeled `assistant` and `sandbox`, outputs expose both:

```hcl
output "agent_id" {
  value = anthropic_beta_agent.assistant.id
}

output "environment_id" {
  value = anthropic_beta_environment.sandbox.id
}
```